The `defer_loading: true` setting in the Claude API marks a tool definition for on-demand loading by the tool search tool, so Claude finds it by searching and does not receive it up front. Each request can include at most 10,000 tools with this setting. The cap applies per request and counts the deferred tools.